**Cleaning up after an accidental key change on GCS: can the stray key be disabled?**

*Someone pointed our Enterprise Frontier Safeguards (beta) Google Cloud Storage bucket at the wrong default key, and attaching it to a workspace fails. I figured that restoring the original key puts everything back under it, so the stray one can go.*

Keep the stray key enabled. Restoring the default doesn't move existing data: objects written under the other key remain encrypted with it. The repair for a customer-owned storage bucket on Google Cloud Storage has three parts:

1. Apply again from the same folder, using the same values, to set the default key back.
2. Check that the plan destroys nothing.
3. Send the Claude Admin API attach request again.

If you can't set the key back, contact your Anthropic account team.